**Sales CSVs in, chart files out, with retries when the numbers look off: which tool?**

*New to the Claude API. Every month I get messy sales exports. I'd like Claude to crunch them, save a cleaned file, and fix its approach if the first pass is wrong. Not sure what to search for.*

Look at the code execution tool on Claude Platform. It runs code inside a sandboxed container, an isolated environment, and it is meant for three kinds of work: analyzing data, generating files, and iterating on a solution. Your workflow touches all three. The totals are data analysis, the cleaned export is a generated file, and reworking a bad first pass is iteration. The code it runs can be Python or Bash.